The Active (fully supported and recommended) Claude Opus models each have a tentative retirement date on Anthropic-operated platforms, stated as "not sooner than":

| Model | Not sooner than |
| --- | --- |
| `claude-opus-5-6` | December 21, 2027 |
| `claude-opus-5-5` | September 22, 2027 |
| `claude-opus-5` | July 24, 2027 |
| `claude-opus-4-8` | May 28, 2027 |
| `claude-opus-4-7` | April 16, 2027 |
| `claude-opus-4-6` | February 5, 2027 |

Partner-operated platforms such as Amazon Bedrock set their own schedules.